# JSON Schema 2020-12 Across the MCP SDKs at the Time of SEP-1613

The Model Context Protocol (MCP) embeds JSON schemas in its messages: a tool's `inputSchema` and `outputSchema`, and the `requestedSchema` of an elicitation. SEP-1613, a Standards Track proposal created on 2025-10-06 that reached Final status, made JSON Schema 2020-12 the dialect that applies when such a schema has no `$schema` field. The proposal also recorded how ready the SDKs were.

The Python SDK was already compatible. It generates schemas with Pydantic, and Pydantic's `.model_json_schema()` defaults to 2020-12, so its output matched the new default.

The Go SDK got there another way: it had completed an explicit implementation of 2020-12, which @samthanawalla confirmed in the discussion of PR #655.

For every SDK other than Python and Go, SEP-1613 was less definite. It said that they might require updates, and, judging from other examples, it expected straightforward or out-of-the-box options to be available.

SEP-1613 settles one question, namely which dialect is the default, and it calls this the foundation. Comprehensive support for the features of 2020-12 is the subject of a separate proposal, SEP-834 (Full JSON Schema 2020-12 Support).

These statements about SDKs describe the situation when the proposal was written. SEP-1613 is preserved as a historical record of the accepted design and does not reflect later protocol changes, so the current MCP specification and its changelog hold the authoritative requirements.